**Five settings for thinking depth on Claude Opus 5**

An API request to Claude Opus 5 that does not specify a thinking depth runs at `high`, the default. Two settings sit below it, `low` and `medium`, and two sit above it, `xhigh` (extra high) and `max`. These five values are the levels of the `effort` parameter, which goes inside `output_config` and governs how much Claude reasons before its final response. In the Python SDK, the lowest level looks like this:

```python
output_config={"effort": "low"},  # low | medium | high | xhigh | max
```